**Who raises and closes data queries in the clinical-trial-protocol skill's plan, and at what point is the database frozen?**

Queries come from two places in the data management guidance of this skill, which is part of Anthropic's anthropics/life-sciences repository. The system generates automated queries for missing or inconsistent data, and monitors raise manual queries during monitoring visits. The site responds by correcting the data or providing an explanation, and a monitor or data manager closes the query after review. The freeze you mention is called database lock. The database is locked for analysis after all queries are resolved and monitoring is complete. At the other end of its life, the database goes through user acceptance testing before go-live.